Chat + Claude Code seats and Premium seats are the two seat types that provide Claude Code, Anthropic's terminal coding tool, on older Claude Enterprise plans. Those plans come in two forms: one has Chat and Chat + Claude Code seats, and the other has Standard and Premium seats. Chat + Claude Code seats go with usage-based billing, and Premium seats go with seat-based billing. A user should confirm holding one of these two seat types before setting up Claude Code.